# `/user/bootstrap` on the Claude apps gateway

`/user/bootstrap` is where a Claude apps gateway serves Claude Desktop its configuration. The configuration contains the model allowlist, disabled tools, and egress allowlist derived from the `cli` or `code` block of the matched policy, together with the `desktop` overlay. Claude Desktop's tabs run on embedded Claude Code sessions whose model requests go through the gateway, and Claude Desktop builds the policy it passes to each of those sessions from this configuration.